A greeting-card generator decides that a Claude API request was declined whenever the response names a reason. When the reason is missing, it polls its own logs and waits for one to be filled in. Some blank cards still reach the print preview.

Both habits rest on the wrong signal. A refusal is a 200 response with `stop_reason: "refusal"`, and that field is the one to test. The `category` and `explanation` fields of `stop_details` are both `null` when a refusal maps to no named category, and that `null` is final, so nothing arrives later. The `content` field is unreliable too: it is empty for a refusal before any output and holds incomplete blocks for one that comes partway through. In Python, on the parsed response body:

```python
refused = response["stop_reason"] == "refusal"
```